`inference.provider` decides more than the destination of model calls on a self-hosted Claude Managed Agents server. It also determines the work needed before agents can use a model newer than the server's release. Under `anthropic` or `bedrock`, there is usually nothing to do. Under `vertex` or `foundry`, the model goes into `model_id_overrides`, and under `gateway` it goes into `model_map`. Whenever one of these steps changes a setting, restart your servers afterward.